**`processQuery` and its tool-use loop**

`processQuery` is the function in the example Kotlin Model Context Protocol (MCP) client that answers one user query. It runs a tool-use loop: it executes every tool Claude requested, sends all the results back in one message, and repeats until Claude replies without tool calls or `MAX_TOOL_TURNS` is reached. That constant is 10. The loop exists because Claude, here `claude-haiku-5-5`, can request several tools in one turn and can request more after reading their results. The client uses MCP protocol version 2025-11-25.

```kotlin
private const val MODEL = "claude-haiku-5-5"
private const val MAX_TOOL_TURNS = 10
```